A merchandiser at a home goods shop edits product pages several times a day and fears that the foreign-language versions will fall behind each change. Reversia, a Claude-powered translation app for Shopify, addresses this by monitoring each merchant's store in real time. When content is created or updated, the platform detects the change and triggers a new Claude translation within 1 to 3 minutes, with no manual intervention. The merchandiser does not have to request or schedule anything after saving an edit. Behind the scenes, Reversia's pipeline runs on Google's Cloud Run, and Cloud Tasks manages job priority. Because the app is fully native to Shopify, merchants manage it from within their existing admin.